`govtribe-market-intelligence` is the skill in the GovTribe plugin for Claude that covers the market for government contracting, abbreviated GovCon. Its description in the Claude marketplace says to use it when the user needs market sizing, buyer or vendor analysis, forecasts, recompetes or recurring intelligence. The same description excludes two kinds of work: "Do not use for pursuit-specific capture or proposal drafting."